An ID beginning with `uprof_` in an Access Transparency event points to a user profile. It tells the organization which profile the content was created under, whether that content was accessed or preserved. Not every `anthropic_access` activity on the Compliance API Activity Feed includes it: content that was not created under a user profile produces an event without the ID. When it is there, the string is found in the `user_profile_id` field.